# Handover note: security controls for our Claude Enterprise organization

Dana, here is what to know as you take over as owner.

**Why we have an IP allowlist.** This beta feature allows covered requests only from IP ranges that we trust. In Claude Enterprise, it makes a stolen user sign-in much harder for an attacker to use, and IP allowlisting does the same for a leaked API key. It can prevent data leaks and reduce the likelihood of charges for abusive use.

**The admin key deserves attention.** Our allowlist extends to the Admin API and the Compliance API when the key covers only this organization, so check that scope on any key you rely on. An Enterprise Admin API key has no expiry. The allowlist won't supply one, because it controls where a key can be used and leaves its lifetime untouched.

**Blocking someone doesn't end their schedules.** A blocked user's cloud scheduled tasks keep starting runs, so you need a separate action:

- To stop new runs for one person, either remove them from the organization or take away any custom roles that grant them the scheduled tasks permission.
- To stop new runs for all members, turn off the **Scheduled tasks** setting, which you can do as an owner. In claude.ai, go to **Organization settings**, open the Capabilities settings page, and find the **Remote sessions** section.

The organization-wide switch has one gap: scheduled tasks that belong to Claude in Slack can keep running after it is off.